**How to set up usage credits for a Claude Team organization**

Usage credits let members of a Claude Team plan keep working after they use up their seat's included usage. You need the Owner or Primary Owner role to follow these steps.

**Enable the feature**

1. Log in to your Team organization and open Organization settings > Usage.
2. In Usage credits, click "Enable".
3. Pay for the credits when prompted.
4. To use auto-reload, choose "Reload when balance reaches" and enter the amount to reload.
5. Set a monthly spend limit for the organization.
6. Turn credits on for specific users or for everyone in the organization.

**Change the organization's limit later**

The Usage and spend limits section shows the current limit, or Unlimited if none exists. Click "Adjust limit", then type an amount and click "Set spend limit", or click "Set to unlimited" to remove the cap. This figure governs the organization's total usage credit spend whatever individual limits say, and a change applies immediately.

**Give one member a personal cap**

Under Spend limits by user, click "..." beside the person, choose "Edit limit", enter a monthly amount and click "Set limit". Picking "Set to unlimited" removes only the personal cap, so the organization's limit still binds that member.

**What members experience**

Members carry on with Claude or Claude Code normally. Credits come into play when someone reaches their seat's usage limit and chooses to keep going. That additional usage is tracked and charged at standard API rates, and Anthropic may change prices and plans at its discretion.